A missing lot number, or a lot logged for the pallet rather than the individual part, leaves traceability incomplete. Anthropic's Claude for Manufacturing plugin responds by enlarging the set of suspect parts and saying so openly. Its `ncr-writeup` skill widens the scope and sets `traceability_complete` to false along with the reason. That wider scope then persists, because `root-cause-capa`, the skill downstream, keeps it and does not narrow it again.